**`repos_added`, `repos_removed`, `repo_count` and `repos_truncated`**

These four fields sit in the `github_access_changes` entries of the `ccr_agent_proxy_profile_updated` activity from the Claude Compliance API (`GET /v1/compliance/activities`). `repos_added` names, in owner/name form, the GitHub repositories that a Claude Code agent proxy profile (a bundle of access policy) can now read and write to. `repos_removed` names those it can no longer write to. `repo_count` is the total number it can read and write to after the change. Either list holds at most 100 entries, and `repos_truncated` indicates that a list was capped and omits some changed repositories.